**Does `upstream.allowed_ips` on the MCP tunnel proxy add to the defaults or override them?**

It overrides them. By default, the proxy in a Claude Enterprise MCP tunnel allows the RFC 1918 private ranges. The list that you set in `upstream.allowed_ips` replaces that default, and every route shares it.

You need to change it when a route, such as one to your OAuth authorization server, points to an address outside the allowed ranges. Add the narrowest range that covers that address, and include the ranges that your other servers use.

Each dot in the name stands for a nested key, so `allowed_ips` sits under `upstream`. Edit it under `gateway.config` in your chart values, or in `config/mcp-proxy.yaml` on Docker Compose.